`x-mcp-header` is an extension property that Model Context Protocol (MCP) proposal SEP-2243 (created 2026-02-04, Final) defines for tool schemas. An MCP server MAY place it in a parameter's schema inside a tool's `inputSchema` to designate that parameter for mirroring into an HTTP header on the Streamable HTTP transport. The annotation sits beside the parameter's other keywords:

```json
"region": {
  "type": "string",
  "description": "The region to execute the query in",
  "x-mcp-header": "Region"
}
```

The SEP records the design as accepted, and the current MCP specification is authoritative.